**When would anyone need to refresh a cloud account that's already linked to their Anthropic organization?**

When a platform gets set up after the link was made. A linked cloud account is one that you've proved you administer, so that your Anthropic programs can apply there. If you later set up Claude Models on Google Cloud (Anthropic managed) or Claude Platform on AWS, a refresh does two things: it verifies the account again, and it links the account's new Claude Platform organization to yours. You can't undo that organization link yourself. For that reason, check for reasons to wait before you refresh, the same way you would before linking an account in the first place.